Once a candidate has reached the point of receiving an offer, several jobs come up: combining base salary, equity and a signing bonus into one total compensation package, composing the letter's wording, and getting negotiation guidance ready for the hiring manager. Anthropic's HR plugin (`human-resources`) covers each of these with one skill, whose description says to use it "when a candidate is ready for an offer" and for those related tasks. The skill is called `draft-offer`.